**Q: I assumed the custom categories file for the Claude Code Security Reviewer Action would be YAML, like the workflow itself. Is that how I should write it?**

No. The file passed to `custom-security-scan-instructions` in `anthropics/claude-code-security-review` is a text file, and it should follow the same format as the action's default categories. Each category starts with a descriptive header in bold, written as `**Category Name:**`. Under the header comes a bulleted list of specific vulnerabilities or patterns to check for, and the descriptions should be clear and actionable. The documented structure looks like this:

```
**Category Name:**
- Specific vulnerability or pattern to check
- Another specific issue to look for
- Detailed description of what constitutes this vulnerability

**Another Category:**
- More specific checks
- Additional patterns to identify
```